A legal operations manager at a hotel group is listing which tool the team should reach for in each kind of dispute. This month alone there is an unpaid invoice, a supplier in breach and a request that a counterparty keep its records.

All three fit the demand-intake skill in the litigation-legal plugin of Anthropic's claude-for-legal repository. Its description says to use it when a user wants to prep a demand letter, run intake before drafting, or capture context for a payment demand, a breach/cure notice, a cease-and-desist, an employment separation or a preservation demand.

The skill's argument hint shows what it accepts:

```yaml
argument-hint: "[title] [--full]"
```

The title names the demand. The `--full` flag runs the complete intake regardless of the skill's heuristics about whether the demand is material.